`ClaudeAgentOptions` configures a run of the Python Claude Agent SDK. The Claude Cookbook session browser tutorial, published March 30, 2026, uses it to set up a minimal single-turn, text-only conversation:

```python
opts = ClaudeAgentOptions(
    model=MODEL,
    cwd=DEMO_DIR,
    max_turns=1,
    allowed_tools=[],
    setting_sources=[],
    permission_mode="default",
)
```

`MODEL` is `"claude-haiku-5-5"` and `DEMO_DIR` is the demo's project directory. With tools disabled and each run capped at one turn, token usage stays minimal.